**Q: One of our Claude Enterprise members already has a monthly cap. I assumed I'd need to delete it before posting a new amount, or I'd end up with duplicates. Right?**

No deletion is needed. Set Spend Limit in the Claude API (`POST /v1/organizations/spend_limits`, a beta organization endpoint) is an upsert, meaning that it creates the limit if none exists and overwrites it in place if one does. The key is the pair of scope and period.

If a member has a monthly limit of `"50000"` ($500.00 in USD) and you post `"75000"` with the same `user_id` and `"period": "monthly"`, the existing limit becomes $750.00. A request for the same member with `"period": "daily"` has a different key, so it leaves the monthly limit alone.